The volunteer maintainer of a small software project has a long introductory file that explains how to install and use the program. One contributor asks for a copy she can edit in Word, and another wants to read it on his Kobo during a commute. The maintainer wonders whether a single tool is meant for both jobs.

Pagespool's Markdown to Word plugin, in the Claude marketplace, includes a component named `markdown-to-word` whose description fits. It says to use the component when someone wants text as a Word document (.docx) that they can edit, or as an EPUB book for an e-reader such as a Kobo or Kindle. It also covers Markdown the person already has, with notes and a README among the examples. The maintainer's file is a README in Markdown, so it is a described input, and both requested formats are described outputs.